**A pairing session on adjusting thinking settings mid-conversation**

Two engineers are tuning a support bot built on the Claude API with Claude Opus 5 and prompt caching.

**Ines:** Spend rose when we left our old model, which didn't think unless we asked it to.

**Tomasz:** That's expected. From Claude 5 onward, models think by default, and those tokens are billed as output. Lower effort, the control over how much Claude reasons, and check `usage.output_tokens_details.thinking_tokens` before and after.

**Ines:** I tried something like that. I drop the top-level effort for small talk and raise it for hard questions. Now our cache hits have fallen.

**Tomasz:** Top-level effort is part of the cached prompt, and so is `thinking.type`. Alter one of them and earlier cached content can fail to match. Hold both constant from the first message to the last.

**Ines:** So effort is frozen for the conversation?

**Tomasz:** Only the top-level value. Per-message effort lets you change it partway and keep the cache.

**Ines:** I also flip the thinking setting once the order-lookup tool returns.

**Tomasz:** That happens inside the tool loop, before the turn is over. The API can drop thinking from that request, and you won't get an error telling you so. If the setting has to change, do it between turns, and remember that a new `thinking.type` can still cost you cache hits.

**Ines:** Last one. At high effort, some replies still have no thinking block.

**Tomasz:** With adaptive thinking, Claude skips reasoning when it can answer directly, and that's the likeliest explanation. Raising effort helps if a request needed more thought, but no level promises a block.